**Telling who emitted each span in a session trace**

Three parties can contribute OpenTelemetry spans to one Claude Managed Agents trace. Your code supplies spans such as `POST /chat`, which can be the parent of the request spans. The Claude API supplies a `SERVER` span for each Sessions API request, nested under a `CLIENT` span with an identical name. Those `CLIENT` spans, together with `anthropic.custom_tool_use` spans for custom tool runs, originate in the Anthropic SDK running inside the application, and getting them requires setting up SDK tracing.